**Keeping the lead agent's context small during heavy reading**

An agent that reads every source itself accumulates all of that text in one context window. Claude Managed Agents (beta) can avoid this by giving each portion of the job to a subagent with a fresh window of its own. The portions proceed at the same time inside one container, and the lead agent, called the coordinator, receives nothing from each subagent except its report. These parallel, isolated streams are the threads of a multiagent session.